The leak response and the compromise response are two different procedures for exposed credentials of a Claude Enterprise MCP tunnel. The leak response applies when one kind of token, either a connect token or a setup token, could be exposed. The compromise response applies when the possible exposure covers both tokens, a private key (of the certificate authority or the server certificate), or an Owner's account.